Remove Plugin Installation Setting is an endpoint of the Claude API's Plugins API. Its method and path are:

```
DELETE /v1/organizations/plugins/{plugin_id}/installation_settings/{target}
```

The call removes the installation setting that an organization-owned Plugin holds for one target. That target is either the whole organization or a single RBAC Group. Only Claude Enterprise organizations can use the Plugins API. It is unavailable to Claude Platform (Claude Console) organizations and to organizations with HIPAA readiness enabled.